**`evaluate(rules, fields, context=None)`**

`evaluate` is the Python function that turns per-rule results into one decision in the engine of the Claude Cookbook guide "Content policy enforcement with Claude". It applies a fixed precedence. The decision is `block` if any fired rule has action block, else `flag` if any rule fired, else `needs_review` if any rule is unknown, else `approve`.

```python
results = [evaluate_rule(r, fields, context) for r in rules]
fired = [r for r in results if r.outcome == "fired"]
unknown = [r for r in results if r.outcome == "unknown"]
if any(r.action == "block" for r in fired): decision = "block"
elif fired: decision = "flag"
elif unknown: decision = "needs_review"
else: decision = "approve"
```